**Briefing: the pg-aiguide plugin**

pg-aiguide is a plugin listed in the Claude marketplace, at claude.com/marketplace/plugins/pg-aiguide. Its subject is PostgreSQL, the database that its listing also calls Postgres and shortens to "pg". The plugin gives an agent Postgres skills and Postgres documentation.

*What it is for.* The listing states the purpose in two sentences: "Give your agent Postgres skills and documentation. Helps AI coding tools generate better PostgreSQL code." The second sentence is the listing's own claim about the result, and the audience it names is AI coding tools that produce code for PostgreSQL.

*What an agent can do with it.* The tagline under the plugin's name reads "Search pg and Tiger docs, learn database skills". That describes two activities. One is searching documentation, which covers two bodies of material: the Postgres docs and the Tiger docs. The other is learning database skills.

*Which tools it provides.* pg-aiguide lists exactly two tools:

- `search_docs`
- `view_skill`

The two names echo the two halves of the tagline, with "docs" appearing in the first and "skill" in the second. Both identifiers are written in lowercase with an underscore between the words.

*Where to find it.* The marketplace page for pg-aiguide carries an "Add to Claude" link, which opens in a new tab.